Success is only one of four ways a request in a Claude message batch can turn out; it may also have errored, been canceled or expired. Expired requests have to be submitted again, so result-handling code should record their IDs.

```java
response.result().expired().ifPresent(expired ->
    System.out.println(response.customId() + ": expired - resubmit"));
```

The same `ifPresent` pattern works for `succeeded()`, `errored()` and `canceled()`. In the Anthropic Java SDK for the Message Batches API, all four accessors are on `result()` of a `MessageBatchIndividualResponse`.